Zero data retention (ZDR) does not cover Claude Managed Agents, which is in beta. The feature is not eligible for ZDR, with a single exception: self-hosted Managed Agents under Legacy ZDR. A Managed Agents session is a stateful resource, and its transcript persists until you delete it. Removing a transcript is therefore an action that the developer takes.